**Our dev team plans everything in Linear. What does the Linear connector for Claude actually claim to help with day to day?**

Its listing in the Claude marketplace names four kinds of work: creating and updating issues, tracking progress, planning cycles, and coordinating development tasks. All four are described as happening through Linear's project management interface, which the listing calls "streamlined." The stated aim, in the listing's own words, is "faster, more efficient workflows." That phrase is the listing's description of the goal, and the listing gives no figures behind it. For a development team, the uses it describes come down to keeping issues current, following how work is moving, and organizing cycles and tasks with natural-language requests.